A legal operations manager helping an attorney through setup wants to know where the answers will be saved and whether the attorney can check them first. In the litigation-legal plugin of anthropics/claude-for-legal, the `cold-start-interview` skill writes the completed practice profile here:

```
~/.claude/plugins/config/claude-for-legal/litigation-legal/CLAUDE.md
```

If the parent directories don't exist yet, Claude is told to create them. The profile's sections follow the template at `${CLAUDE_PLUGIN_ROOT}/CLAUDE.md`, which serves as the scaffold, and the footer of the written file is dated. The attorney does get a review step. Before finalizing, the skill instructs Claude to confirm with the user by asking: "Here's what I captured — anything wrong?" The manager can point the attorney to that moment as the place to catch a misheard answer.